**What about Python types with no TypeScript counterpart, like Decimal or pathlib? I gather the rulebook in the kit's toml dogfood run didn't cover them.**

Correct, that row was missing. The run1-toml difference report in Anthropic's code-migration-kit-with-claude-code repository proposed, as Amendment 9, a "no-analog-types" scope row. Decimal, numpy scalars and pathlib would each get an explicit disposition: either drop the type with a shim class preserved, or provide a typed extension point. The gap was visible in Translation A, the rulebook-driven TypeScript port of toml 0.10.2's encoder. It carried nine SILENCE markers, which flagged questions the rulebook or inventory left unanswered, and the report traced three of the nine to this one missing row.